**Finding colleagues, teams and channels in Microsoft 365**

Colm coordinates emergency drills for a city. He keeps a hand-made spreadsheet of coworkers and of the teams and channels he belongs to, and pastes it into Claude Desktop whenever he plans who to contact. He would rather have Claude look these up.

The Microsoft 365 connector in Claude for Government can do so once an admin allows three permissions. Release 2026.09.30.1 added them to the connector's **Read access** list under Config > Integrations:

```
People.Read
Team.ReadBasic.All
Channel.ReadBasic.All
```

They let Claude search for people and list a member's teams and channels. They require Claude Desktop 1.32885.1 or later. Colm asks his admin to select these permissions in the **Read access** list, and makes sure that his own copy of Claude Desktop is at that version or newer.